To find a way into the Zoom Meeting SDK iOS API reference, a developer can start from `annotated.md`, `classes.md`, `files.md`, `hierarchy.md` or `pages.md`, or from the entries written as `functions*` and `globals*`. These are the "Key API Entry Pages" named by the iOS Reference Map. The map belongs to the Zoom plugin, the partner-built Claude plugin for Zoom integrations in the anthropics/knowledge-work-plugins GitHub repository.